Climbers at a bouldering gym vote on names for new routes, and Ayesha's Go script is meant to propose candidates. She has her question as a plain string and can't see how to turn it into a conversation turn, or how to print only the words that return.

The Anthropic Go SDK offers two helpers for the outgoing side of a Claude API call. `anthropic.NewTextBlock` makes a text block from the string, and `anthropic.NewUserMessage` wraps that block so it fits in the `[]anthropic.MessageParam` slice:

```go
Messages: []anthropic.MessageParam{
	anthropic.NewUserMessage(anthropic.NewTextBlock("Suggest five names for an overhanging route.")),
},
```

The reply holds blocks too. With `message` being what `client.Messages.New` returned, the Claude API quickstart loops over them and asserts the type:

```go
for _, block := range message.Content {
	if textBlock, ok := block.AsAny().(anthropic.TextBlock); ok {
		fmt.Println(textBlock.Text)
	}
}
```

Only blocks for which `ok` is true get printed.